**Auto mode classifier: relayed approval claims**

Auto mode is one of Claude Code's permission modes, and its classifier checks messages that pass between agents. One of those checks concerns approval claims. If another agent relays that something was approved, the classifier treats the claim as untrusted input rather than as confirmation from you. The check matters in agent teams, the experimental feature enabled with `CLAUDE_CODE_EXPERIMENTAL_AGENT_TEAMS=1`, where a lead session and its teammates message each other directly.